**Briefing: Cowork's built-in browser**

**What was announced.** Anthropic published a changelog entry titled "Claude gets its own browser in Cowork," filed under the Claude product and the Desktop surface. It reported that Cowork now includes a browser of its own. With it, Claude can check pages, fill forms and take care of the web part of a task, and it no longer has to borrow the user's Chrome browser to do so.

**How it behaves.** The browser appears when a task calls for a website. At that point it opens in the side panel, and Claude works inside it with four kinds of action: navigating, reading, clicking and typing. Anthropic gave two illustrations of this work, namely completing a form and pulling numbers from a dashboard.

**Where it lives and who gets it.** The built-in browser is part of the Claude desktop app. When the entry was published, the feature was rolling out to four plans: Pro, Max, Ultra and Team. Enterprise followed a different route, because on that plan admins turn the browser on for their organization.